A Claude Code slash command can work on a file that the user chooses at call time, as in `/document src/api/users.ts` or `/compare-files src/old-api.ts src/new-api.ts`. The plugin-dev plugin's example commands handle this with the lines "Generate comprehensive documentation for @$1" and "Compare @$1 with @$2". In each, a positional argument (`$1` or `$2`) supplies the path, and the `@` in front marks it as a file reference. The combined form is `@$1`, shown in the command-development skill's simple command examples.